**Claude GitHub App: when to suspend, uninstall or unlink**

The Claude GitHub App should be suspended or uninstalled only after you turn off Claude Approvals, the GitHub pull request check that reports who still has to approve. The same timing applies to unlinking your GitHub organization. Taking any of these three steps first carries two risks: a required **Claude Approvals** check can block merges, and GitHub can continue to count approving reviews that Claude left on open pull requests.